**`BetaIncompleteTextBlock` and `BetaIncompleteThinkingBlock`**

`BetaIncompleteTextBlock` and `BetaIncompleteThinkingBlock` are two members of the `BetaIncompleteContentBlock` union in the Claude beta Messages API. The text block has `type: "incomplete_text"`, a `text` string, and a `citations` field that is either an array of `BetaTextCitation` or null. The thinking block has `type: "incomplete_thinking"` and a `thinking` string. With illustrative string values, the two shapes look like this:

```json
{ "type": "incomplete_text", "citations": null, "text": "The answer is" }
```

```json
{ "type": "incomplete_thinking", "thinking": "First, compare the" }
```